**`ArgumentError` from `Anthropic::Client.new` in Ruby**

`ArgumentError` is raised by `Anthropic::Client.new` when two or more of `api_key:`, `auth_token:`, `credentials:`, and `config:` are passed, in the Anthropic Ruby SDK release for Claude API version `2026-10-21`. A `nil` argument counts as not passed, and the platform clients keep their own rules.

```ruby
Anthropic::Client.new(api_key: api_key, auth_token: auth_token) # ArgumentError
```

With exactly one, the client uses it and doesn't fall back to the environment or a profile on disk. Earlier versions raised only for `credentials:` combined with `config:`. Otherwise they sent the key if there was one, or the token if not.